A credit analyst keeps exporting files from a data vendor and uploading them into her conversations with Claude. She wonders whether Claude could reach the vendor's system itself.

MCP Connectors do this. Each one gives Claude access to a specific data source over the Model Context Protocol (MCP), an open standard that lets Claude query the provider's system directly rather than working off an uploaded copy.

Anthropic's guide "Claude for the financial industry" says this is important for firms with strict data-residency or entitlement requirements. The guide treats connectors as one of three building blocks for customizing Claude, next to skills and plugins. For her line of work, it lists Dun & Bradstreet, Moody's and Verisk as MCP connectors for credit and risk data.